`login()` appears in just one of the Zoom plugin's Contact Center iOS patterns, the chat pattern. It comes immediately after `chat.initialize(with: item)`, and both calls sit inside the `status == .initial` check. In this code `item` is the `ZoomCCItem` for chat. The video and scheduled callback patterns initialize their services without calling `login()`.

```swift
let chat = ZoomCCInterface.sharedInstance().chatService()
chat.chatDelegate = self
if chat.status == .initial {
    chat.initialize(with: item)
    chat.login()
}
```